**Realizing halfway that Claude needs more direction**

Devon, a data engineer, delegated a cleanup of some import scripts to Claude an hour ago. Over lunch a colleague mentions that one of those scripts is about to be retired, and Devon sees that Claude needs steering while the job is still underway.

The task is running in a Claude Code cloud session, meaning a session on cloud infrastructure that works with code from a GitHub repository and normally proceeds without active supervision. For this moment, Devon can use the "Open in CLI" option, where CLI stands for command-line interface. "Open in CLI" is the option to choose on realizing mid-task that Claude needs guidance.

For future tasks where Devon expects frequent course correction from the start, a local Claude Code session in Claude Desktop, the terminal, or an IDE is the better fit.